**Decision guide: how many trigger scenarios should a plugin agent have?**

The answers below come from the triggering guide in the agent-development skill of plugin-dev, Anthropic's toolkit for building Claude Code plugins. A scenario is one situation in which the agent should be used, written as a bullet under the agent body's "When to invoke" heading.

**What is the fewest an agent can have?** The minimum is 2, usually one explicit and one proactive.

**What does the guide recommend?** It recommends 3-4: explicit, proactive, and one implicit or edge case.

**Where is the ceiling?** The maximum is 5. Going beyond that, the guide says, "bloats the body without adding routing signal."

**Which kinds of trigger should the scenarios span?** The guide names four types and advises aiming for 2-4 scenarios across them:

- In an explicit request, the user directly asks for what the agent does.
- In proactive triggering, the assistant invokes the agent after relevant work, with no explicit ask.
- In an implicit request, the user implies the need without naming the agent.
- In a tool-usage pattern, the agent should follow a particular tool-use pattern.

**Does a different wording deserve a new scenario?** It does not. When one intent is commonly phrased several ways, the author collapses the variants into a single prose scenario that names the variation. The guide's example is a pre-PR sanity check in which the user signals, in any phrasing, that a pull request is coming: "ready to open a PR", "I think we're done here", "let's ship this".

**How many triggers go in the frontmatter?** The `description:` field names 2-4 trigger scenarios as noun phrases. It stays a single line of flat prose within the YAML scalar, and it ends with the pointer to the body's "When to invoke" section.